The `/case-brief` skill in the law-student plugin of Anthropic's claude-for-legal repository lists, among the things it does not do, briefing a case the student hasn't read. In drill-me mode, one of the plugin's two learning styles alongside explain-to-me, a holding check enforces the limit. Claude asks the student to state the holding before anything else: "You've read this case. What's the holding? One sentence." A student who cannot state it is made to read the case again.